A news-digest product has two audiences. Staff previews should always run the newest Claude setup, while subscriber digests should stay on the setup the editors approved last week.

Claude Managed Agents (beta) handles this through the `agent` field of `POST /v1/sessions`. An agent is a saved, versioned configuration, and a session is one run of it. The field accepts two forms.

A plain string ID uses the agent's latest version, which suits the previews:

```
agent: "agent_abc123"
```

An object pins an explicit version, which suits the subscriber digests:

```
agent: {type: "agent", id, version}
```

Here `id` and `version` are the stored `agent.id` and `agent.version` of the approved configuration. When editors update the agent, new preview sessions pick up the change, and new digest sessions keep using the pinned version until the developer passes a different one.